**Claude Fable 5.1 and fallback credit on two cloud platforms**

Claude Fable 5.1 is a permitted fallback model for Claude Fable 5.2, meaning that it can take over a request that Claude Fable 5.2 declined. On Amazon Bedrock and on Claude Models on Google Cloud (Google managed), it has a restriction: the only fallback credit it accepts is credit from a refusal in the `cryptanalysis` category. Fallback credit is what a retry redeems by sending a credit token.